**`disableNonessentialServices` in Code sessions**

`disableNonessentialServices`, a managed-configuration key of Claude Desktop on third-party (3P), treats code hosts differently in Code sessions. When it is `true`, the app doesn't read the status of GitLab merge requests or Gerrit changes. GitHub pull requests are not affected by the key. To find a session's pull request, the app looks up the name of the session's branch on the repository's GitHub host, using the user's own GitHub sign-in. That lookup also happens before the branch is pushed.